A property management firm uses an agent to schedule repairs. Its developer keeps a hand-built list of unanswered approvals, because sessions sometimes go quiet and he can't tell what they are waiting for.

Claude Managed Agents (beta) reports this on the session's event stream. If a tool call is still waiting when the session has nothing else to do, the session emits a `session.status_idle` event whose `stop_reason.type` is `requires_action`. The `stop_reason.event_ids` array lists the calls still waiting on the application.

That list holds more than approvals. It also includes calls to custom tools, which the application runs itself, that need a custom tool result. For IDs whose `evaluated_permission` is `"ask"`, the firm sends a `user.tool_confirmation`. One limit applies: in a session with async tools, `session.status_idle` might never come, so those calls are answered when their tool-use event arrives.